Omar, a mobile developer, remembers opening a useful changelog page during a coding session three weeks ago, but he can't recall the full address.

The built-in browser in Claude Desktop on third-party (3P) 20.3155.0 or later can suggest it. While **Keep cookies** in the **Browser** pane's menu is **Shared**, the app keeps visited addresses on the device, encrypted. The address box in **Code** then suggests pages that he visited in the last 30 days, so he looks for the page there.

The suggestion may be missing for a few reasons. If his administrator set `codeSessionRetentionDays` to a period shorter than 30 days, the app deletes the addresses after that period. The feature works only while **Keep cookies** is **Shared**. Addresses also aren't kept in a HIPAA-ready organization on the Enterprise Admin Console.